**My understanding is that Claude doesn't read every installed Skill in full at the start of a task. Do I have that right?**

Yes. Claude Skills, which are folders of instructions, scripts and resources, use what Anthropic calls progressive disclosure. As described in the March 5, 2026 guide "Skills explained," Claude first scans Skill metadata, meaning descriptions and summaries, to find relevant matches. If a Skill matches, Claude loads its full instructions. Executable code or reference files included in the Skill load only when needed. The guide puts the metadata at ~100 tokens and the full instructions at <5k tokens. Anthropic says that this architecture lets you have many Skills available without overwhelming Claude's context window.